**Q: How long does a scheduled Cowork task keep permission to delete files, and can an admin shorten that or turn it off?**

Use the managed key `mcpScheduledTaskApprovalLifetimeDays`. Claude Desktop v5.1231.0 (2026-11-10) extended it so that it also sets the number of days a scheduled Cowork task's approval to delete files in one of its folders lasts. A value of `7`, for example, gives that approval a week, and `0` turns the delete approval off.

If you leave the key unset, the delete approval lasts 30 days. That 30-day default covers deletion only: with the key unset, the task's other approvals still have no time limit.